**Converting captured requests before measuring thinking breaks**

Traffic recorded on an older Claude model may be refused on replay before any `thinking` block is compared with its conversation. Look for sampling values that differ from the defaults (`temperature`, `top_p`, `top_k`), a final message that is an assistant prefill, a `tool_choice` forced to `any` or `tool`, and a `thinking.type` of `enabled` or `disabled`. Claude Fable 5.2 rejects all of these ahead of the preserved-thinking check, which is why such requests need converting first.